A file that an agent writes to `/workspace` disappears when its sandbox stops if self-hosted Claude Managed Agents on Docker Compose has been rolled back to 0.16.x or an earlier release. The agent also can't find the files that it had there before. Both symptoms have the same cause: those releases run without mounting session volumes. The older files aren't lost, because each volume still exists on disk and you can copy its contents out.